Consider a chatbot built on the Claude API that can communicate with its user only by SMS, through a tool named `send_text_to_user`. Such a bot should respond with a tool call in every situation, either sending a text or calling another tool to look up data, and it should never fall back on a non-tool response. The setting that expresses this requirement in the Anthropic Python SDK is `tool_choice={"type": "any"}`. Because this forces tool use, the choice of model is limited: Claude Haiku 5.5 accepts the request, while Claude Opus 5.5, Claude Sonnet 5.5, and Claude Fable 5.1 return a 400 error.